**Q: Attach request, Amazon S3, `already_registered`. Can I fix it myself or is this a support case?**

That depends on which field failed in the Admin API attach request for External Storage (customer-owned storage for Enterprise Frontier Safeguards, beta).

For `transcripts_storage`, contact your Anthropic account team.

For `safeguards_storage`, use the same fix as at activation. If another organization has used the AWS account, first check that you deployed Anthropic's setup file for this bucket. If the check still fails, or no other organization has used the account, register a new bucket name with a key and roles of its own.

When your IAM roles have fixed names, such as `anthropic-efs-ingest`, this failure at attach can also mean that another organization has used the AWS account.